`tres-invoice-bill-matching` is a skill in the TRES Finance plugin for Claude Code that links a TRES ledger transaction to an open invoice or bill (AP/AR, accounts payable and receivable) in an ERP (enterprise resource planning) system. It picks the payment account from the chart of accounts (COA) and can optionally align fiat values. Finally, it syncs the transaction to the connected ERP, which is Xero, QuickBooks Online or NetSuite.